**Why layouts fail on narrow screens**

A layout breaks when something in it cannot adapt to a narrower screen. Anthropic's article "Build responsive web layouts" (October 10, 2025) traces such failures to fixed-width elements, inflexible grid configurations and rigid container constraints. In stylesheets these commonly appear as a container given a fixed pixel width where a `max-width` would do, a CSS Grid `repeat()` built from fixed pixel columns, or absolute positioning that assumes specific viewport dimensions.

The remedy is to swap rigid rules for fluid ones. Claude Code can analyze stylesheets for these patterns and suggest `max-width` with percentage-based constraints, or `auto-fit` Grid columns with `minmax()` functions. The article's example refactor of a product dashboard showed this in practice. Claude Code scanned `layout.css` for fixed-width styles and overflow-causing patterns, and reported 3 issues with line numbers and recommendations. It then substituted `max-width`, flex basis and `grid-template-columns` with `auto-fit` for the fixed widths, and added media queries where particular breakpoints needed adjustment.

The choice of layout method depends on the shape of the content. Grid works better in two dimensions, the article says, when rows and columns both need precise control, when cards must align in both directions, or when items should fill available space automatically. Flexbox excels in one dimension, where cards should wrap naturally according to the width available.

Navigation has its own set of remedies. Claude can propose a hamburger menu with a breakpoint, changes to padding and font sizes that prevent wrapping, or a restructured hierarchy that takes less horizontal room. Which one applies turns on the diagnosis: too many items, items that are too wide, or containers that don't flex properly.